**The `stats` object of a session thread**

`stats` is the field that holds a thread's timing in the example response of List Session Threads (`GET /v1/sessions/{session_id}/threads`), a beta Managed Agents endpoint of the Claude API. It has three numeric members, named `active_seconds`, `duration_seconds` and `startup_seconds`. In the example, every one of them is 0.

```json
{
  "stats": {
    "active_seconds": 0,
    "duration_seconds": 0,
    "startup_seconds": 0
  }
}
```